**Getting your tools to people on claude.ai, desktop, mobile and Cowork**

Suppose your MCP server, the program that gives Claude its tools, runs on your machine and works with Claude Code, and you now want others to use it on claude.ai, in Cowork, or in the Claude desktop and mobile apps. Those surfaces can't reach a `localhost` address. Host the server where the internet can reach it, at a public HTTPS URL. People then add that URL in Claude as a connector. If the server lets anyone call its tools, add sign-in first.